On her first day, Noor, a junior analyst, is told that the team's plugins are "in the repo." She starts cloning it and copying folders around by hand.

The repository is a hosted Claude Code plugin marketplace, a catalog of plugins defined by `.claude-plugin/marketplace.json`, and she can register it with one shell command. For a GitHub repository:

```bash
claude plugin marketplace add <owner>/<repo>
```

She replaces `<owner>/<repo>` with the team's GitHub owner and repository. The same command also works with the repository URL in that position. Noor needs access to the repository, which may be private.

Once the marketplace is registered, she installs plugins from it by name with `claude plugin install`. The install id has the form `<entry-name>@<marketplace>`, where the first part is the plugin's `name` in the marketplace file and the second is the marketplace's name.